Juro contracts is a listing in the Claude marketplace for the MCP server offered by Juro. Once connected, the server gives users access to contract intelligence directly from Claude. The listing describes its scope as querying and working with contracts throughout their lifecycle, and it carries an "Add to Claude" button for connecting the server.